**The cost of trimming an old tool result**

An agent running on Opus 5.5 trims a tool result from an early turn and sends the next request to the Claude API. Because Opus 5.5 has preserved thinking, the `thinking` blocks after that turn no longer match the history they were produced from. Two outcomes are possible on any model with this check. Either the reasoning that follows the edit is lost, which is termed `drop_block`, or the whole request is rejected, which is termed `error`.